Overnight test runs had filled `/tmp` on a QA tester's Linux workstation, and in the morning Claude Code wouldn't open:

```text
Claude Code's temporary directory /tmp/claude-501 could not be created: the volume holding /tmp is full (ENOSPC). Free space on that volume, or set CLAUDE_CODE_TMPDIR to a directory on another one, then try again.
```

On macOS and Linux, Claude Code makes this private temp directory at startup and exits with code 1 if it can't. For `is full (ENOSPC)`, the tester can free disk space on the volume the message names, or set the `CLAUDE_CODE_TMPDIR` environment variable to a directory on another volume.

A related wording, `your disk quota on the volume holding /tmp is used up (EDQUOT)`, refers to the user's own quota. The fix for that one is to delete your own files on that volume that you no longer need.